# Paused, By Claude

**Paused** with **By Claude** on a task's page in Claude Desktop on third-party (3P) shows that an unattended run of a recurring Code tab task paused its own task. In version 19.28495.1 or later, such a run can do this without asking, in every permission mode, and the app notifies the user. A deny or ask rule for `mcp__scheduled-tasks__update_scheduled_task` still applies. From version 20.12914.0, a Claude tab run in **Auto** on macOS and Linux can also pause its own task without asking, provided the safety classifier allows it.